To help prevent shadow IT, a company can stop people from using personal and other outside Claude accounts in Claude Desktop on managed computers; admins apply that block. Owners can restrict the workspace folders people use with Claude, and admins can set the most-used desktop settings with no device management push. These controls are Claude Desktop settings for Claude Enterprise, which Owners manage in Organization settings, a beta capability as of November 5, 2026.